**Wrote my middleware function in Python. Where does it plug in? I can't tell what the `Anthropic` client expects.**

It goes into the `middleware` parameter of the client constructor in the Anthropic Python SDK. That parameter takes a list, so a lone function still sits inside brackets. Middleware here means a function that runs around each request and response.

```python
from anthropic import Anthropic

# One middleware
client = Anthropic(middleware=[logging_middleware])

# Several middleware
client = Anthropic(middleware=[first, second])
```

In this snippet, `logging_middleware`, `first` and `second` are middleware functions you have already defined. If you have more than one, pass them all when the client is created. They run in the order you register them, so `first` wraps `second`.